An undocumented option combination could still be intended, as with test, migration or recovery modes, so the user is consulted before it is reported as a finding. The user is also consulted when a single guard or the set of security-relevant options grows too large to enumerate exhaustively; the question then is which mechanisms come first, with priority set by exposure, never alphabetical order. Both pauses are instructions in the Configuration Interaction Audit, stage 3 of the Claude Security plugin's attack-surface-analysis skill.